**We're rotating our observability platform's credentials through Terraform, authenticating with an organization-scoped personal key. Any risk?**

Yes, you could lose telemetry exports. On the Claude API, the Anthropic Terraform provider should have a credential with the `org:admin` scope, not an organization-scoped personal or service account key, when it changes workspace members, external keys or OpenTelemetry destinations.

Suppose an apply replaces the credentials on an `anthropic_telemetry_destination` and the API refuses your key. The destination stays on its previous credentials. When your observability platform then revokes those, the destination's exports stop. Before the rotation, switch the provider block to a federation profile whose rule has `org:admin` or a login made with `--scope org:admin`.